A connector that appears under its directory listing's name and URL, without managed sign-in and with no RBAC Role assignment, is what an owner gets by enabling it in claude.ai and choosing no options. It is immediately usable by members whose role grants all connectors. A Claude Enterprise organization gets this identical setup when it enables the connector through the beta Admin API endpoint Approve Connector Request.